Two teams want their SPIFFE workloads to call the Claude API through Workload Identity Federation. The first already serves an OIDC discovery document at a public HTTPS address. Provided the URL meets Anthropic's URL field constraints, Anthropic can read it there, which is `discovery` mode. The second team exposes no such endpoint, so it exports the trust domain's JSON Web Key Set (JWKS) and registers the keys with Anthropic directly. That option is `inline` mode.